My understanding is that the Tres Finance ERP skill always books realized gains and losses to one global account. Is that right?

That is mistaken. The tres-erp-rule-suggestions skill in the TRES Finance plugin for Claude Code has Claude ask how gain/loss should be scoped, and the options depend on the cost basis mode. In `by_asset` mode (inventory tracked per asset across the organization), gain/loss can be global or per asset group. In `by_wallet` mode (inventory tracked per wallet), the choice is per wallet or per wallet group. During the same part of the discussion, Claude also asks about fee accounts: one generic account, or one per chain.